Which credentials does a Python service need to verify Claude Managed Agents webhooks and then work a self-hosted environment's queue? Three values come from the process environment. The environment key in `ANTHROPIC_ENVIRONMENT_KEY` authenticates the client, `ANTHROPIC_ENVIRONMENT_ID` names the environment, and the client itself picks up `ANTHROPIC_WEBHOOK_SIGNING_KEY` for use by `client.beta.webhooks.unwrap()`. The client is the asynchronous one, built with the environment key as its auth token:

```python
client = anthropic.AsyncAnthropic(
    auth_token=os.environ["ANTHROPIC_ENVIRONMENT_KEY"],
)
```